**Worked example: a firm litigator runs the Legal Builder Hub cold start**

Consider a litigator at a midsize firm who runs the cold-start-interview skill of the Legal Builder Hub plugin (anthropics/claude-for-legal). The steps below follow what the skill tells Claude to do.

Asked how long reference material bundled in a community skill should be trusted before a reminder to verify it, the litigator first replies "a little while." That is free-form prose, so Claude rejects it and asks again. A valid answer reads `N days`, `N months` or `N years`, with N a positive integer up to 120. The second reply is `4 months`. Because it is a single number and not a set of per-category answers, it applies to regulatory content only.

Four months is tighter than the regulatory default of 6 months, so it replaces that default. Procedural content stays at 12 months, stylistic content at 24 months, and unknown content, from skills that don't declare freshness, at a cautious 3 months. Claude writes these values under `## Freshness reminders` in the practice profile, between `## Sources I trust` and `## Installed starter pack`.

Team size feeds the default mode in `allowlist.yaml`, the file the installer reads before fetching anything. Midsize, large, in-house and government users get restrictive mode, which refuses unknown sources until they are added, so that is the litigator's default. Solo lawyers and small teams would be offered permissive mode. Claude confirms the mode in either case and never writes permissive without explicit consent.

For firm litigation, the starter pack is the litigation-legal plugin plus lpm-skills for matter planning and budget. A colleague doing in-house commercial work in tech would instead be pointed to the commercial-legal plugin plus lpm-skills for matter intake and scope control.